When a person asks for meeting notes to be summarized, three questions need answers: what is the background, what should be done, and what should the result look like? Those answers are context, action, and format and style. The Claude Academy course Claude 101 names them setting the stage, defining the task, and specifying rules, and together they make up an effective prompt for Claude.